# Troubleshooting Claude Code agent view around updates and exits

Agent view (`claude agents`) is the research-preview screen for Claude Code background sessions. It has changed quickly, so the installed version often explains odd behavior.

**`claude agents` fails with `unknown option`.** The command rejects any flag that your version does not support yet. An older Claude Code install can also differ from current behavior in other ways.

**New sessions lost your model or permission mode.** After an auto-update, an agent view left alone for about an hour can relaunch itself on the new build. Before v2.1.274, the relaunched view retained only `--cwd` and configuration flags such as `--settings` and `--mcp-config`, so sessions dispatched later started without your defaults. Version 2.1.274 made the relaunch preserve `--model`, `--effort`, `--permission-mode`, `--allow-dangerously-skip-permissions`, and `--agent`.

**macOS asks for folder access again after an update.** With the native installer, versions before v2.1.295 could run the host processes of restarted background sessions from the binary's own path. macOS can list that path as a separate entry, which could bring the prompts back. Starting with v2.1.295, sessions that restarted together after an update ran their hosts from one folder, `~/.local/share/claude/ClaudeCode.app`.

**Sessions stopped shortly after you left agent view.** The supervisor is what restarts a background session's process. On macOS and Linux, v2.1.295 stopped `claude agents` from launching a new supervisor when it exits while none is running; earlier versions launched one. In that situation, running sessions stop about a minute later unless you run this again:

```bash
claude agents
```

Agent view can print a notice about this as it exits.